Owen reviews pull requests for an open-source plugin catalog in his spare time. When a teammate proposes automating version updates, he pictures fifteen separate pull requests waiting every morning, none showing whether the new code was checked.

That isn't how the `bump-plugin-shas` action in anthropics/claude-plugins-community delivers its work. This GitHub Action refreshes the pinned commit SHAs of external marketplace entries. It commits all bumps that passed validation to one branch, set by the `pr-branch` input (default `bump/plugin-shas`), pushes it, and opens or updates a single pull request. The body of that pull request links back to the workflow run, which serves as the validation evidence Owen wants to read. The `base-branch` input defaults to the repository's default branch, so with no configuration he gets one pull request from `bump/plugin-shas` to review.